A Claude Messages API response object has the fields `id`, `type`, `role`, `content`, `stop_reason`, `stop_sequence`, `stop_details`, and `usage`. The example below shows an ordinary reply that Claude completed naturally (`end_turn`). In it, `type` is `"message"`, `role` is `"assistant"`, `stop_sequence` and `stop_details` are both `null`, and `usage` holds the `input_tokens` and `output_tokens` counts.

```json
{
  "id": "msg_01234",
  "type": "message",
  "role": "assistant",
  "content": [
    {
      "type": "text",
      "text": "Here's the answer to your question..."
    }
  ],
  "stop_reason": "end_turn",
  "stop_sequence": null,
  "stop_details": null,
  "usage": {
    "input_tokens": 100,
    "output_tokens": 50
  }
}
```